Once a Zoom whiteboard exists, a Claude user may need to find it, open it, change its metadata or remove it. Four tools match those jobs: `list_whiteboards` lists boards, `get_a_whiteboard` retrieves one, `update_a_whiteboard_metadata` changes its metadata, and `delete_a_whiteboard` deletes it. They are the tools for existing whiteboards in the Claude marketplace plugin named Zoom Whiteboard for Claude.